The head of a penetration testing firm is scheduling client engagements and needs to know how long Anthropic will take to clear her team for offensive security work with Claude.

That clearance comes through the Cyber Verification Program (CVP), and the review target depends on what is requested:

| Application | Target |
| --- | --- |
| Defense Access | Two days |
| Red Team Access | Two weeks, though reviews are currently taking longer because of high demand |
| Specialized Access | No set target |
| Managed service or constrained product | About one week |

Authorized penetration testing belongs to Red Team Access, so she should plan for two weeks and allow extra time. Specialized Access, for authorized testing of critical infrastructure, takes longer than Red Team Access because Anthropic reviews every organization in depth in collaboration with the US government. These figures are targets only.